Right after a long session is condensed, a chess-analysis app starts receiving 400 errors. It copies its last few messages forward untouched, including the reasoning Claude produced about the previous move.

The app uses threshold compaction on the Claude Messages API (beta, header `compact-2026-01-12`) and reinserts recent turns after the `compaction` block that holds the summary. Claude wrote those turns' `thinking` and `redacted_thinking` blocks while the full history was present. On models with preserved thinking, the blocks fail the prefix check once a summary stands in for that history, and a failed check can produce a 400 error. Filter them from each reinserted assistant turn. In Python:

```python
content = [
    block
    for block in message["content"]
    if block.type not in ("thinking", "redacted_thinking")
]
```

Text and tool blocks pass through the filter. If it leaves an assistant turn with nothing, remove that turn from the list.